**My setup script adds an MCP server to Claude Code with `--client-secret` and then stalls at a prompt asking for the secret. How do I skip that?**

Provide the secret in the `MCP_CLIENT_SECRET` environment variable. It holds the OAuth client secret for MCP servers that require pre-configured credentials. When it's set, adding a server with `--client-secret` avoids the interactive prompt.

Export it earlier in the script, ahead of the command that adds the server:

```bash
export MCP_CLIENT_SECRET="your-client-secret"
```

In Windows PowerShell the equivalent line is:

```powershell
$env:MCP_CLIENT_SECRET = "your-client-secret"
```

Keep `--client-secret` on the command itself; the variable supplies the value that the prompt would have asked for.